A junior developer at an events agency has written code that tries to drop attendees into a webinar as soon as the page opens, and he wires up his event listeners somewhere afterward. His mentor asks him to check whether the calls happen in the right sequence.

The Meeting SDK Web Client View preflight runbook in the Zoom plugin (Anthropic's knowledge-work-plugins repository) gives the lifecycle order to confirm:

1. Initialize the SDK and register event handlers.
2. Authenticate the SDK session or token.
3. Join or start the meeting or webinar with role-appropriate credentials.
4. Handle in-meeting events and network and media state updates.

Measured against this list, his code has two problems: handler registration belongs in the first step, and joining comes third, after authentication. He reorders the page to match before looking for other causes.